**Our backend is written in Go and has no Python runtime. Does that rule out letting Claude execute code through the Claude API?**

No. Your backend doesn't run that code at all. The code execution tool is a server-side tool, meaning it runs on Anthropic's infrastructure instead of in your application. Claude executes its code there, inside a secure, sandboxed container.

Your part is to put this definition in the request's `tools` array:

```json
{
  "type": "code_execution_20260120",
  "name": "code_execution"
}
```

Those two fields are the whole definition. The tool needs no schema, and you write no function to carry out the work, so the language of your service makes no difference to where or how the code runs.